The "Set an installation setting" operation of the Claude Enterprise Plugins API is `POST /v1/organizations/plugins/{plugin_id}/installation_settings/{target}`. It needs the `write:plugins` scope and works on organization-owned plugins, where `{target}` is `organization` or a group ID. The body has one required field, `installation_preference`, whose value is `required`, `auto_install`, `available` or `not_available`. If the target has no setting, one is created; otherwise its value is changed. The response is the setting. Repeating the target's current value changes nothing.

```json
{ "installation_preference": "required" }
```